Every Claude plan includes access, in the US, to the replacement for the retiring Intuit QuickBooks connector. The platforms named for it in the December 7, 2026 Claude changelog are web and desktop. That replacement is the new Intuit QuickBooks plugin, which lets people catch up on their books in Claude.